Security leaders who want to see how Anthropic's own security team evaluates AI agents can read an account by the company's Deputy CISO, Jason Clinton. He sets out what his team learned from adopting agentic AI and the framework it built for assessing risk, so that agents can be built and deployed securely. The article is titled "Zero risk isn't the job: a CISO's guide to agentic AI."